Mthunzi Juarez is building an internal form that lets team leads request a new set of Claude access for their Slack channel. He wants to know the minimum the form must collect and what to check before submitting.

The form feeds Create Bundle in the beta Claude Tag API, where a Bundle is a named set of access Claude can use in Slack. Only one body parameter is required: `display_name`, the Bundle's name. It must be a single line, must not be blank, and may be at most 200 bytes in UTF-8. Because the limit counts bytes, his check should measure the UTF-8 encoded length. No uniqueness check is needed for the request to succeed, since another Bundle may carry the same name.

```json
{ "display_name": "Payments on-call" }
```

`description` and `instructions` are optional.